`service_tier`, added to `group_by[]` on the cost endpoint of Claude Platform's Usage and Cost Analytics API, shows how much spend already runs on the batch tier:

```
GET /v1/organizations/analytics/cost
  group_by[]=model
  group_by[]=cost_type
  group_by[]=token_type
  group_by[]=service_tier
```

One exception applies. A Claude Enterprise organization has no split by service tier, which means that the batch share cannot be read this way there.